**Timeline: Datadog's road to Temper**

Temper is Datadog's verified, policy-driven runtime in which agents build their own tools. A claude.com article of July 21, 2026 traces it through three earlier projects, each of which exposed the bottleneck for the next. The article frames the path as a move from mechanization, where agents do more of the work, to industrialization, where work becomes repeatable, verifiable, controllable and scalable.

**2024: Courier.** Datadog introduced this distributed queuing system after one year of building it completely by hand and from scratch. Sesh Nalla, Datadog's VP of engineering, says, "The difficulty was not building the parts; it was making the interactions between them observable, testable, and verifiable."

**September 2025: BitsEvolve.** In this closed-loop evolutionary optimization harness, a council of models generates code variants, and a cascade of benchmarks, tests and production observability decides what survives. Its bottleneck was that feedback loop, because evolution is only as good as the environment it adapts within.

**Next: Helix.** Claude Code did most of the construction of this Kafka-comparable streaming service, with one human steering. Nalla says it was fully functional in a few days, and that shadowing showed opportunities where it could be 2x to 5x cheaper. Operational hardening took more time and more than one person, and the rollout was still in progress when the article appeared.

**Then: Temper.** With Helix, Nalla says, the bottleneck moved again. Agents could build large parts of the system, but humans still had to coordinate shipping to production through tools and mechanisms built for humans. Temper was the runtime that Datadog built to meet that need.